How long does the Anthropic C# SDK hold off between one attempt at a Claude API request and the next? It doesn't resend immediately after a retryable error such as 429 Too Many Requests. The fallback is a short exponential backoff. When the response states a wait time, though, the SDK waits for that amount of time, which it reads from the `retry-after` header.